Turning off Claude Tag read-only mode is sometimes the only way to make a change. Certain changes it refuses from people, such as disconnecting a Slack workspace, have no endpoint in the Claude Tag API, the beta for Claude Enterprise organizations. An organization owner must switch the mode off for these. From that moment it refuses nothing in claude.ai or Slack until an owner turns it back on.